**Q: Where's the switch for async tools in Claude Managed Agents? I went looking for a boolean on the agent in the Go SDK.**

Look at the session parameters instead. You enable async tools when creating the session, through the `AsyncTools` field of `anthropic.BetaSessionNewParams`. The value is a union, and you choose its `OfEnabled` variant with a pointer to an empty params struct:

```go
session, err := client.Beta.Sessions.New(ctx, anthropic.BetaSessionNewParams{
    Agent:         anthropic.BetaSessionNewParamsAgentUnion{OfString: anthropic.String(agent.ID)},
    EnvironmentID: environment.ID,
    AsyncTools: anthropic.BetaManagedAgentsSessionAsyncToolsParamsUnion{
        OfEnabled: &anthropic.BetaManagedAgentsSessionAsyncToolsEnabledParams{},
    },
})
```

In this snippet, `agent` and `environment` are existing objects, and `client.Beta.Sessions.New` is in the Go SDK's beta namespace. `AsyncTools` can be set together with other session fields such as `VaultIDs`.